Tomás edits podcasts and built a small session timer with Claude. He wants it to float above his audio editor, start when he presses a key combination from any program, and tell him when time is up. He has no wish to let a timer near his recordings.

The middle permission level of Claude's "Install as app" beta feature fits his case. That feature turns a Claude artifact into a Mac or Windows app, and at the level called "App permissions," apps can ask to use common features that Claude can tightly control. Anthropic's examples are creating always-on-top windows, listening for global shortcuts, and sending notifications, which match his three wishes.

The timer asks for these features, and Tomás decides whether to allow them. Running programs and reading, changing, or deleting files belong to a separate level, Full computer access, which his timer doesn't need.